Suppose a PHP script needs an in-memory report to be available to Claude for one day and wants to print the expiry time. With Anthropic PHP SDK 0.43.0 or later and no beta header, the Files API handles it in one upload:

```php
use Anthropic\Core\FileParam;

$temporary = $client->files->upload(
    file: FileParam::fromString($content, 'report.txt', contentType: 'text/plain'),
    expiresInSeconds: 86400,
);
echo $temporary->expiresAt?->format(DATE_ATOM), "\n";
```

One day is 86,400 seconds, supplied as `expiresInSeconds`. The resulting timestamp, formatted with `DATE_ATOM`, comes from the file's `expiresAt` property.